**Q: I've been presenting the AI Fluency Framework to my class as a set of best practices to follow. A colleague says that's only half of it. What am I missing?**

Your colleague is right. The AI Fluency Framework works on two levels. It is a normative guide, which is the part you have been teaching: it steers people toward better practices. It is also a descriptive model, meaning that it describes what actually happens when people work with AI. Claude Academy's course on teaching AI Fluency treats an understanding of this dual nature as crucial for educators, because students need to grasp both how AI interactions work and how to improve them. Add the descriptive side to your lessons alongside the guidance.